On Monday, Anthropic accepted a print shop chain's application; the vendor of its quote-writing tool plans the routing change for Thursday. The chain asks which day counts. It also mentions that walk-in buyers chat with Claude through a kiosk running on the same tool.

Thursday counts. Zero data retention (ZDR) for an approved end customer applies only after the platform sends that customer's requests through its Claude API workspace with ZDR, which it does once the user profile's `data_retention_exemption` status is `active`. The vendor should tell the chain this directly.

The kiosk is a separate matter. When an end customer serves Claude to their own customers, ZDR covers only their internal use. Requests from the chain's staff writing quotes move on Thursday, while the kiosk requests stay in the workspace with 30-day retention.